**`policy_attestations` and the beta it depends on**

`policy_attestations` is the user profile field to read in the Claude API when looking for a customer's Enterprise Frontier Safeguards (EFS) eligibility mark. Java and PHP call it `policyAttestations`; C# and Go call it `PolicyAttestations`. Retrieve the profile with the `platform-efs-attestation-2026-11-05` beta, because without it the field might be empty and the response can't confirm a mark. A mark made in the Claude Console might have the type `unspecified`, which still counts.